After a nightly catalog job failed, Priya's first instinct was to spend the morning loosening her product schema: dropping fields, flattening arrays and rerunning until something passed. A colleague asked whether she even knew the schema was at fault. She didn't.

Priya's job uses structured outputs in the Claude Agent SDK, which validates an agent's final JSON against a schema. Two different causes end in the same subtype, `error_max_structured_output_retries`. One is validation failure, where the agent's attempts didn't match the schema. The other is a model fallback that retracts a finished output mid-stream with no successful retry afterwards, and that involves no validation failure at all. The error result message carries an `errors` list that distinguishes them. Reading that list comes before any schema debugging: it tells Priya whether validation failed or a fallback took the output back.